**Written and declined units: how their notes differ in Claude Security**

A fix run of the Claude Security plugin for Claude Code writes a note, `F<n>.md`, for each unit, where a unit is one selected finding. What the note holds depends on whether a patch was written or the unit was declined. The "panel" below is the independent verifier plus a fresh reviewer who challenges the diff.

| Topic | Written patch | Declined unit |
| --- | --- | --- |
| Verdict | Trust label: verified by a panel of agents | How many attempts were made and that none passed the panel's review |
| Explanation | The summary | The reason |
| Claims | The claims | Any claim not made with confidence |
| Diffstat | The patch's diffstat | The rejected attempt's diffstat, when the verifier reviewed a diff |
| Checks | Tests run and the `git apply --check` outcome | Not listed for this kind |
| Next step | How to apply the patch | The original recommendation |

A declined note has a second possible verdict. When the unit's `confirmed` field is false, the note says the review found the finding not exploitable as the report describes at this revision.

Two details belong to the written patch's note. Its apply command has the report path shell-quoted, so a space in a parent directory's name does not break pasting. Its diffstat shows a rename as `old => new`, names a file's permission change beside the path, and sizes a binary file as `(binary)`.

Both kinds of note share one part: the attack paths the fresh reviewer reported, each listed under its kind. The kinds are `opened`, `still_reachable` and `set_aside`. A set-aside path is marked as not addressed by that unit.